**Questions and answers on running nf-core/sarek 3.7.1**

These answers follow the reference for the nf-core/sarek variant-calling pipeline in the nextflow-development skill of Anthropic's Bio-Research plugin.

**What is the test command, and what should it produce?**

```bash
nextflow run nf-core/sarek -r 3.7.1 -profile test,docker --outdir test_sarek
```

The expected duration is about 20 minutes, and the expected products are aligned BAMs and variant calls.

**Where do the analysis-ready BAMs go?** With `--outdir results`, they are written to `results/preprocessing/recalibrated/` and match the pattern `*.recal.bam`.

**Which folders hold the variant calls?** Inside `results/`, germline VCFs land in `variant_calling/haplotypecaller/` and filtered somatic VCFs in `variant_calling/mutect2/`. The layout also includes `variant_calling/strelka/` and, at the top level, `multiqc/`.

**How are variants annotated?** Two annotation tools are offered: `snpeff`, which provides functional annotation, and `vep`, which stands for Variant Effect Predictor. The annotated VCFs in the documented layout appear in `annotation/snpeff/`.

**Which tools deal with copy number?** The reference lists three tools under CNV (copy number variant) callers. It describes `ascat` as copy number, `controlfreec` as CNV detection and `tiddit` as SV (structural variant) calling.

**What if a whole-genome run exhausts its memory?** For out-of-memory errors on whole-genome sequencing (WGS) data, the recommendation is to set `--max_memory '128.GB'`.